The Claude for Manufacturing plugin has a set procedure for a commercial rate that is not set anywhere. The skill is told to block the line, name the rate, say which lines it blocks, and name both ways to set it. For labor, the user can say "update our labour rate" to record it on the plant's rates page, or set `MFG_LABOR_RATE`. The rate is asked for once. On a yes it is saved to the rates page and not asked again.